An organization building on the Claude Platform may want its API usage divided by product, by team, or by environment, with each division shown on a separate line in cost and usage reporting. The Claude Console provides this separation through a feature named Workspaces, which Anthropic lists among the cost controls for building on the API.